**Q: One plugin in our GitHub-connected marketplace is obsolete. My Enterprise Admin key has `write:plugins`, so I can just call DELETE on it and upload the replacement, right?**

No. The scope is the right one for writes, but the marketplace type rules out both steps. In the Claude Enterprise Plugins API, a marketplace whose source is `github`, `gitlab` or `public_git` is synchronized from a Git repository. Nothing can be uploaded to it, and `DELETE /v1/organizations/plugins/{plugin_id}` cannot remove its plugins.

The reason is that the next synchronization would undo either change. Make the edit in the Git repository: remove the obsolete plugin there and add the replacement there. Uploads and API deletions apply to marketplaces with the `manual` source.